**Q: We pinned Anthropic.Aws at 0.4.0 a while back and now want to call claude-fable-5 from our .NET app. Which release picked that model up, and did anything come with it for refusals?**

Support for claude-fable-5 arrived in the next release. Version 0.5.0 of Anthropic.Aws, the AWS package of the Anthropic C# SDK, came out on 2026-06-09 and added support for two models: claude-mythos-5 and claude-fable-5. That addition included support for server-side fallbacks on refusal, meaning that the fallback after a refused request is handled on the API's side and not in your client. Your pinned 0.4.0 (2026-05-11) predates all of this, so move to 0.5.0 or later. The same 0.5.0 release also added client-side fallbacks middleware for API providers that do not support server-side fallbacks.